# The Skill Object in the Claude API

When a developer calls `POST /v1/skills`, the Create Skill endpoint of the Claude API, the uploaded files become a new Skill and the response is a Skill object. The object has seven fields: `type`, `id`, `created_at`, `updated_at`, `display_name`, `latest_version_id` and `source`.

The simplest is `type`, which for Skills is always the string `"skill"`. The two timestamps are ISO 8601 date-time strings. `created_at` records when the Skill was created, and `updated_at` records when it was last updated. `display_name` holds a label meant for people to read.

Identity belongs to `id`, the Skill's unique identifier. A sample value is `skill_01JAbcdefghijklmnopqrstuvw`, but both the format and the length of Skill IDs may change over time. A program should therefore store an ID whole and avoid relying on its current shape.

A Skill holds one or more Skill Versions, and `latest_version_id` is the ID of the newest of them. Whenever a reference names `latest`, this is the version that it resolves to. Because no Skill exists without at least one version, the field is always set, including on a Skill that was created a moment ago.

Origin is described by `source`. It is an object, and the value sits in its nested `type` field, read as `source.type`. Four values are possible:

| `source.type` | Where the Skill comes from |
|---|---|
| `"custom"` | Authored by the platform user and private to their workspace |
| `"anthropic"` | Published by Anthropic, shared and read-only |
| `"anthropic_example"` | A sample Skill published by Anthropic |
| `"plugin"` | Resolved from an installed plugin |

The top-level `type` and `source.type` answer different questions. The first says that the object is a Skill, and the second says who or what supplied it.